Working backward from launch shows what a Claude Platform application must have in place. Real traffic is preceded by test requests that verify the setup. Those come after the approval of one user profile for the entire application, whose ID goes on every request. Approval is preceded by organization setup, where the workspace step is done in the Claude Console, unless the organization is set up already. Read forward, this is the order of work for the whole-application path of Enterprise Frontier Safeguards (EFS).